A developer at a game studio is setting up a daily agent that summarizes player feedback on the studio's own machines. Filling in the web form in the Claude Console, she picks her self-hosted environment and then cannot find any way to add the memory store that holds the agent's notes. She begins to suspect the combination is unsupported.

The combination is supported. In Claude Managed Agents (beta), a scheduled deployment, which starts agent sessions on a cron schedule, can attach memory stores when it targets a self-hosted environment. The gap is in the Claude Console deployment form, which does not currently offer memory stores for self-hosted environments.

The fix is to attach the memory store through the API or the SDK instead of the form. Deployments are created and managed with the Deployments API, part of the Claude API.